Something looks off to a developer at a genealogy website. He is preparing to retire an early connection between Claude and the site's archive search servers, and his organization's Owner reports that the connection's page in claude.ai has nowhere to list connect tokens.

That absence identifies the tunnel's type. An MCP tunnel from the research preview can be recognized on its claude.ai page by any of these signs:

- a **Beta** badge
- a **Beta token**
- no **Connect tokens** section

If an organization already has a research preview tunnel in claude.ai, the first thing to do is read "Upgrading from research preview", before starting the removal steps for an MCP tunnel in Claude Enterprise. Tunnel removal is permanent, so the developer checks the page for these signs and does that reading before he touches connectors or stops anything on his cluster.